A car-rental chain's desk agent shows three symptoms. It quotes availability without checking the fleet. It sits idle while a slow transfer request to another branch completes. And every request carries definitions for a huge catalog of tools when only a few matter.

For the first, forced tool use (Messages API) makes Claude call a tool instead of answering directly, and it can require one specific tool, such as the fleet lookup.

For the second, async tools (Messages API) let your code answer the slow call right away, let Claude keep working, and send the tool's result once it is ready.

For the third, the tool search tool, a platform feature, lets Claude search your tool catalog and load only the tool definitions it needs for the customer at the desk.